**Pre-production audit: isolation checks for Claude Code self-hosted runners**

Use this audit before connecting a Claude Code self-hosted environment (public beta, Team and Enterprise plans) to production systems. A runner is the process you deploy to execute cloud sessions. Each statement below should be true of the deployment.

**Network**

- Outbound traffic from runner and session containers is denied by default at the organization's own network boundary. This holds for every environment.
- No runner container shares a loopback address with the host or another container, because each has a separate network namespace.

**Filesystem**

- Every runner process owns a working directory that other processes on the host can neither read nor write.
- A session can't modify `--hooks-dir`, the wrapper script, or the host's `~/.claude/`. They are built into the image or mounted read-only.

**Repository settings**

- `--confine-repo-settings` is set to `enforce`, so the runner refuses a session whose repository violates the repo-settings guard. If the flag was never set, the mode is `warn`, which logs the violation but still spawns the session. The value `off` disables scanning. The guard runs regardless of `--trust-workspace`.
- The team knows what the guard looks for in committed settings: a non-empty `env` block, an operator-posture override such as `sandbox.enabled: false`, and grants resolving outside the session's workspace. Those grants are `additionalDirectories` entries, `sandbox.filesystem.allowWrite` or `allowRead` entries, and `Edit`, `Write`, or `NotebookEdit` rules in `permissions.allow`.
- The team also knows the guard's limits. Other repository configuration, such as hooks, `.mcp.json`, and Bash rules, falls outside the scan even in `enforce` mode.